**Checking served skills before a release**

Hannah curates the skills that her company's MCP (Model Context Protocol) server offers to its support team. Before each release she opens them one by one to look for malformed headers and mismatched content.

The MCP Inspector CLI automates this with `--verify`, which works with `skills/list` or `skills/get`. It runs the SEP-2640 conformance, digest and frontmatter checks and writes one JSON report per skill on stdout.

```bash
mcp-inspector --cli --config ./mcp.json --server myserver --method skills/list --verify
```

The exit code tells failures apart. Code `7` means a skill violated SEP-2640. Code `8` means the read bounds stopped the run before every skill was checked; `--skill-catalog-max-skills` and `--skill-catalog-max-bytes` set those bounds. Code `13` means `skills/list` returned no skills, which is non-zero because "verified" over an empty catalog would be a false pass.